Billing, deployments, product analytics and code each have one service with a connection guide in Claude Tag. For billing the guide covers Stripe, for deployments Vercel, for product analytics Amplitude, and for code GitLab. GitHub is a separate case that is managed through the Claude GitHub App. In all four guided setups, the admin should connect an account dedicated to Claude, since members of channels where the connector applies can use it.